**Q: We already set a telemetry endpoint in Claude for Government, so I figured role changes and key creations are flowing to our collector. Is that the same thing as the Compliance API?**

They are two separate log streams. The **Telemetry endpoint** setting on the Claude for Government Config page configures the OpenTelemetry export from the Claude applications, which sends per-session tool and telemetry events to a collector you specify. The Compliance API is the stream for administrative audit events, such as sign-ins, role changes, key creations, and seat assignments, and your own scheduled job polls it over HTTP. To see role changes and key creations in your SIEM, connect the Compliance API. Use the OpenTelemetry export for session-level tool activity.